**My connector's upload tool creates a record, so running it twice would make duplicates. What should the server do if the finishing call shows up again?**

Refuse it. In a Claude connector upload through the experimental MCP files extension (`io.modelcontextprotocol/files`), the second call carries `requestState` and runs the tool. If the tool is unsafe to run twice, your MCP server has two cases to handle without a second run:

- A repeat of a second call that already succeeded gets error `-32602`.
- When two copies of a second call arrive at once, the server runs the tool once and answers the other copy with `-32602` or `isError: true`.

Test both cases with curl, and begin each one with a new first call.